# Troubleshooting: Claude Tag ignored a changed Slack message

These entries cover Claude Tag, which is Claude working in Slack channels, when an edit or a deletion does not have the expected effect.

**Symptom: I edited my message to add `@Claude`, and no task started.**
An edit never starts a new task or re-addresses Claude, even when the edit inserts the mention. Send a new message that contains `@Claude` and states the need in the same message, whether that is a question, a task, or a problem to investigate.

**Symptom: I rewrote my instruction in a running thread, and it did not steer Claude as a reply would.**
Each edit is delivered to Claude as a note that shows what the message said before and what it says now. A note is not the same as a reply. Both wordings are also added to the session's transcript, which means the earlier text is still part of what Anthropic stores after the edit.

**Symptom: I deleted my reply, and Claude still used what it said.**
No notification is sent to Claude when a reply is deleted. It keeps the version it had already read, and removing the reply from Slack leaves it in the session's transcript.

**Fix for the last two symptoms.**
Post the correction as a fresh reply in the same thread. Replies are what Claude responds to, so they are the way to change direction and the way to walk back an earlier message. For example:

```
Ignore my earlier message about the vendor quotes. Leave them out of the summary.
```